**I set `browserExternalPageTools` to `"off"` and Claude still works on outside websites in the desktop app. What value does it want?**

It wants the string `"disabled"`, in `managed-settings.json`:

```json
{
  "browserExternalPageTools": "disabled"
}
```

The Claude desktop app also takes `"disable"`, in either case. Those are the only two accepted values for stopping Claude's tools from reading or acting on external pages in the Browser pane. Anything else, including your `"off"`, leaves the tools on, and a non-empty string that matches neither value logs a warning. With the key unset, which is the default, Claude's tools work on external pages. The Claude Code terminal CLI ignores this key.